Quota visibility and usage analytics are among the things a team gains by moving from Amazon Bedrock to Claude Platform on AWS, and both come through the Claude Console. Getting into that console starts on the AWS side. A customer of this Anthropic-operated service signs in to the Claude Console by way of the AWS Console.